**Shipping a new Claude Gateway version on Cloud Run**

Running `terraform apply` again with the same image tag leaves the Cloud Run service on its existing revision, so it is not a way to upgrade Claude Gateway. Building the image is outside what the example Terraform module in anthropics/claude-code does. An upgrade starts with repeating `docker build` and `docker push` under a tag that has not been deployed before, and it ends with changing the module's `image_tag` variable to the new tag.